**Q: Hang on, the session call in the minimal Claude Managed Agents Java example never mentions a model or a system prompt. Did they forget?**

Nothing is missing, because those values were set one step earlier, on the agent. The example splits its settings across two builders.

`AgentCreateParams` carries the name, the model (`claude-opus-5-6`), the system prompt and the toolset. `SessionCreateParams` carries the reference to that agent, the environment ID, the async tools setting and the title. The session points at an agent that already exists and already holds its model, prompt and tools.

One exception applies: a session can override the model, system prompt and tools for that session only, using the `agent_with_overrides` form of `agent`. The minimal example does not use that form.